Take an unattended job on a server where no identity provider is available, still calling the Claude API with a legacy workspace key. Workload Identity Federation is meant for workloads that have an identity provider, and CLI sign-in is meant for code run on your own computer, so neither matches this job. What remains is a Developer API key tied to an identity: a personal key or a service account key. Since the job is unattended, the service account key is the type to pick.